Before asking for more capacity on Claude Models on Google Cloud (Anthropic managed), gather five things for the Claude Console's **Request higher limits** form. The models go in **Which models?**. Peak input and output rates go under **Peak tokens per minute**, in **Input** and **Output**. A monthly estimate in whole US dollars goes in **Expected monthly spend**, and a single address goes in **Contact email**. Your use case and reason belong in **What are you building, and why do you need higher limits?**, which is also where you mention needing a higher monthly spend cap.